During code review for a service that calls Claude Sonnet 5, one check catches a guaranteed failure: look at whether the request sets a sampling option. If it does, the API answers with a 400 error in place of a response from the model. The fields to search for are `top_k`, `top_p`, and `temperature`, and the fix is to delete them from the request.